An API key must never be pasted into chat, and one that ends up in a transcript has to be rotated. The permitted routes are an export already in the shell environment (checked first), a paste into a pre-created, gitignored `my-agent/.env` with chmod 600, or a new export in the founder's own terminal. So that the build never stalls, the founder learns early where to fetch each API key, connector token or webhook while all keyless work is staged. These rules come from launch-your-agent, Anthropic's Claude Code skill for Claude Managed Agents, under the phrase "heads-up early, hand over late".